A literature-review bot built by Tomás, a graduate student, fetches long papers one after another. He wants old fetched text dropped automatically and is looking for a sensible first configuration.

Tool-result clearing, a beta feature of the Claude API, fits because papers can simply be fetched again. It swaps older tool results for placeholders on the server. A typical setup in Python:

```python
betas=["context-management-2025-06-27"],
context_management={
    "edits": [{
        "type": "clear_tool_uses_20250919",
        "trigger": {"type": "input_tokens", "value": 30_000},
        "keep": {"type": "tool_uses", "value": 4},
        "clear_at_least": {"type": "input_tokens", "value": 10_000},
    }]
},
```

Here `trigger` is the context size, in input tokens, past which clearing can fire. `keep` counts tool uses, so the four most recent results survive. `clear_at_least` sets a minimum of 10,000 tokens per firing. These numbers are a starting point, and Tomás should test other values against his own workload.